A classroom aide prepares supplies from the materials list before students arrive. She cuts out the picture cards and counts them, hoping the number on the list matches the words provided and that nothing she sets out goes unused.

The output contract of Anthropic's `k12-lesson-plan-creation` skill requires the materials list and the lesson phases to agree exactly. Every listed item is used by a named phase. Every counted set matches its enumeration, so "Picture cards, 18" lists 18 words.

The rule also runs from the student page back to the plan. Everything a student page has students use, whether a handout, cards, a manipulative, a source or a tool, is named both in the plan's Materials and in the phase that uses it. If the worksheet calls for a manipulative, the aide should find it on her list.